**`mid-session-refresh` after a rejected credential in Claude Desktop on 3P**

`mid-session-refresh` is the value of `CLAUDE_HELPER_CONTEXT` that a credential helper receives when Claude Desktop on 3P tries to recover a running session. By default, once that session's credential is rejected, the app runs the helper (the executable in `inferenceCredentialHelper` that prints an inference token) again with this value, so that the session recovers without interrupting the user. The helper should prefer a silent refresh, since the user is waiting on a turn. Setting `inferenceCredentialHelperSilentRefreshEnabled` to `false` turns this default off.